How do you confirm that the replacement containers, and not the originals, handled a request? While a Claude Enterprise MCP tunnel runs two Docker Compose projects during a no-gap change, either can take a call. So you repeat tool calls from Claude and watch the proxy log of the new project alone, using `docker compose -p "${NEW:?}" logs mcp-proxy`, where `NEW` is that project's name. Any failed call blocks the next step. The result you are waiting for is a status of `202` or `200` on a line that reads `request completed`.